A freelance contractor building a session bot for a language school has an empty settings structure in front of him and wants a reference for which fields to fill in at startup.

The Zoom plugin for Claude, in Anthropic's knowledge-work-plugins repository, includes an initialization example for the Zoom Video SDK for Linux. It fills a `ZoomVideoSDKInitParams` with the Zoom domain, turns logging on with a log file prefix, and sets the raw data memory mode for video, screen share and audio to the same heap value:

```cpp
ZoomVideoSDKInitParams init_params;
init_params.domain = "https://zoom.us";
init_params.enableLog = true;
init_params.logFilePrefix = "bot";
init_params.videoRawDataMemoryMode = ZoomVideoSDKRawDataMemoryModeHeap;
init_params.shareRawDataMemoryMode = ZoomVideoSDKRawDataMemoryModeHeap;
init_params.audioRawDataMemoryMode = ZoomVideoSDKRawDataMemoryModeHeap;

video_sdk_obj->initialize(init_params);
```

Here `video_sdk_obj` is the `IZoomVideoSDK` object returned by `CreateZoomVideoSDKObj()`. All three memory-mode fields take `ZoomVideoSDKRawDataMemoryModeHeap` in this example.